**The round: unit of work in eval hill-climbing**

A round is one pass through the loop that improves a Claude-powered app against a fixed eval. Its four stages always come in the same order:

`analyze -> apply -> run -> record`

Analysis settles which change to try. That change is then applied to the app, the eval is run on the modified app, and the result is recorded. The next round begins again at analyze.